January 2026 answers two questions about Claude Opus 4.7. The first is how far its knowledge extends at its fullest and most dependable, which is what the reliable knowledge cutoff measures. The second is where its training data ends, recorded as the training data cutoff. Both values sit a few months before the model's release on April 16, 2026, and both are given as Jan 2026 for Opus 4.7.